`claude_projects` labels sessions from the new projects experience in the `product_surface` field, which identifies the product in Compliance API session responses. Such sessions are a project's conversation and its threads. The remote session endpoints at `/v1/compliance/apps/sessions/remote` return them regardless of where they run. Only Claude Enterprise organizations can call these endpoints, and coverage of the new projects experience is in beta.